**Required fields of `BetaComputerScrollInput`**

`BetaComputerScrollInput`, the input for the computer toolset's `scroll` action in the Claude beta Messages API, requires two fields. `scroll_amount` is a number giving how many "clicks" of the scroll wheel to apply. `scroll_direction` has the type `BetaComputerScrollDirection`, which allows four string values:

```
BetaComputerScrollDirection = "up" or "down" or "left" or "right"
```

Neither field is marked optional, so a scroll input always states both an amount and a direction.